**Incorrect verdicts in the Claude Cookbook RAG evaluation**

The end-to-end evaluation recorded in the Claude Cookbook retrieval augmented generation (RAG) guide of July 2, 2024 marked an answer incorrect when it missed the key point of the reference, called the Correct Answer. Claude 3.5 Sonnet, the judge, applied this even when the content of the answer may have been valid. One question concerned the advantage of prompt engineering. The RAG pipeline's answer cited resource efficiency and cost-effectiveness, while the expected point was adapting a model through context in the prompt, so the answer failed.